Three places work for Claude Code's OpenTelemetry exporter variables: managed settings, a developer's shell, and a developer's `~/.claude/settings.json`. A repository is not among them, so it has no way through these variables to enable telemetry, pick its destination, or capture content. Apart from a conditional ability to switch a signal off with `none`, Claude Code disregards exporter variables found in the repository files `.claude/settings.json` and `.claude/settings.local.json`.